A classic Claude project that everyone in a Team or Enterprise organization could once use may become private without its creator touching it, and anyone whose only access came from its public status is then locked out. Re-enabling sharing later doesn't make the project public again. The cause is an Owner switching off project sharing for the entire organization, which makes public projects private.